The pagination cursor of the Claude Code Analytics API is the opaque token returned in `next_page` and sent back as the `page` parameter. It encodes the position of the last record and keeps pagination stable even as new data arrives. Each pagination session also maintains a consistent data boundary, which ensures that records are neither missed nor duplicated.